The ASCII backspace byte is what gets sent when you hold Ctrl and press H, and for that reason Claude Code does not allow the combination to be rebound through custom keybindings. Windows users have two factors to look at when working out how Claude Code interprets this keypress. One is their terminal, and the other is an environment variable named `CLAUDE_CODE_BS_AS_CTRL_BACKSPACE`. The shortcut in question, Ctrl+H, belongs to Claude Code's reserved set.